**My worry with a generated research report is numbers drifting between the spreadsheet and the text. What does the initiating-coverage skill check for that, and for citations?**

Its Task 5 quality checklist, in Anthropic's anthropics/financial-services repository, has items for both. On data accuracy, all numbers must match the financial model exactly, revenue figures must be consistent across tables and text, and the price target must match the valuation analysis. Growth rates have to be calculated correctly, and percentages must sum to 100% where applicable. On citations, all figures and all tables need source lines, and Claude is told to test 5-10 random hyperlinks to verify that they work.